If your requests go to the Claude API or to Microsoft Foundry, one Opus model has no fast mode listing for you, even though it supports that faster inference configuration elsewhere. Its fast mode is available on exactly two platforms, Claude Models on Google Cloud (Anthropic managed) and Claude Models on Google Cloud (Google managed), where `speed: "fast"` enables it. That model is Claude Opus 5.6. For fast mode on the Claude API, the Opus models listed are Claude Opus 5.5 (available) and Claude Opus 5 (research preview).